Lena, a data engineer at an architecture practice, is loading role entitlements from the firm's Claude Enterprise organization into a warehouse table. Her first parser looped over the response as if it were a bare list, and it failed.

The Claude API's List RBAC Role Permissions endpoint (Claude Enterprise organizations only) answers a successful call with HTTP 200 and a JSON object, not a list. That object has three top-level fields:

```json
{
  "data": [
    {
      "action": "use",
      "resource": {
        "organization_id": "3c4f5e6d-7a8b-49c0-9d1e-2f3a4b5c6d7e",
        "type": "organization"
      },
      "type": "rbac_role_permission"
    }
  ],
  "has_more": true,
  "next_page": "eyJjdXJzb3IiOiAicmJhY19yb2xlXzAxIn0"
}
```

The permissions sit in the `data` array, which is what Lena should loop over. The boolean `has_more` says whether results exist beyond this page, and `next_page`, a string or null, is the cursor for fetching them.